`requires_action`, which signals a pending tool ask, outranks `budget_reached` in a budgeted multiagent Claude Managed Agents session. If one thread is at `requires_action` and another is paused at `budget_reached`, the session as a whole reports `requires_action`. The client answers the ask as usual. Settle events, which resolve work in progress and include `user.tool_confirmation` and `user.custom_tool_result`, are not blocked by the cap.